The Brand24 app for Claude supports summary requests, and its Claude marketplace listing gives the example "Summarize my project from the last 30 days." The project here is one of the user's Brand24 projects. According to the listing, the result is a concise overview covering four things: key trends, spikes in mentions, sentiment changes and the most important discussions.